`tool_use_id` links a `tool_result` block to the `tool_use` block that it answers. When Claude Fable 5.1 returns several `tool_use` blocks in one response, each receives its own result, and all results go back in a single user message. A call that cannot be fulfilled still gets a block, with error text in `content` and `"is_error": True`. In this Python fragment, `block` is a `tool_use` block and `path` is a file that was not found.

```python
tool_results.append(
    {
        "type": "tool_result",
        "tool_use_id": block.id,
        "content": f"File not found: {path}",
        "is_error": True,
    }
)
```